**Fixing the dynamic import error in a Claude Code mod**

Validation of a Claude Code mod can stop with this message:

```text
a dynamic import(); a hooks module imports its own files with an import declaration
```

The cause is an `import()` call in the mod's code. Switching to `require` isn't the fix, since all of a mod's files have to be written as ES modules for Claude Code's static analysis (mods call for v2.1.287 or later). Move the load to the top of the file as a declaration, in the form `import { name } from './file.js'`.